Domain knowledge about basis mechanics and trading strategies is held, within the LSEG Financial Analytics Plugin, in the `bond-futures-basis` skill. The figures for a bond futures basis analysis come from LSEG's tools for pricing bond futures, pricing bonds, working with yield curves and retrieving historical data. The command that uses those tools and points to that skill is `/analyze-bond-basis`, published in Anthropic's GitHub repository anthropics/financial-services.